All students of a coding bootcamp share one mentor persona, and whoever asks first after class starts waits longest. The backend is written in Python.

Prompt cache pre-warming stores the shared system prompt before students arrive. With the Python SDK, `system` is passed as a list of blocks so that the `cache_control` breakpoint can sit on the text block, and `max_tokens=0` stops any generation:

```python
client = anthropic.Anthropic()

prewarm = client.messages.create(
    model="claude-opus-5-6",
    max_tokens=0,
    system=[
        {
            "type": "text",
            "text": "You are an expert software engineer...",
            "cache_control": {"type": "ephemeral"},
        }
    ],
    messages=[{"role": "user", "content": "warmup"}],
)
print(prewarm.stop_reason)  # "max_tokens"
print(prewarm.content)  # []
print(prewarm.usage)
```

`prewarm.usage` shows whether a write happened, through `cache_creation_input_tokens`. The real system prompt has to reach the minimum cacheable token count for the model and platform, and this default entry has a 5-minute lifetime.